# Worked Example: Planning a Hooks Skill for a Claude Code Plugin

The skill-development skill, part of the plugin-dev plugin in anthropics/claude-plugins-official, uses a hooks skill as its planning example for Claude Code plugins. A skill is a directory with a SKILL.md instruction file and optional supporting files. This page follows that example from analysis to description.

**The analysis.** Developers repeatedly need to validate hooks.json and test their hook scripts. Two utilities would help with that: `scripts/validate-hook-schema.sh` and `scripts/test-hook.sh`. Detailed hook patterns belong in `references/patterns.md`, which avoids bloating SKILL.md.

**The directory.** No `init_skill.py` is involved, since that script belongs to the generic skill-creator. A plugin skill is built by hand inside the plugin's `skills/` directory, with the real plugin and skill names substituted for the placeholders:

```bash
mkdir -p plugin-name/skills/skill-name/{references,examples,scripts}
touch plugin-name/skills/skill-name/SKILL.md
```

**The description.** The `description` field in the YAML frontmatter at the top of SKILL.md says when the skill applies. The skill-development skill gives this as its good example:

```yaml
description: This skill should be used when the user asks to "create a hook", "add a PreToolUse hook", "validate tool use", "implement prompt-based hooks", or mentions hook events (PreToolUse, PostToolUse, Stop).
```

It rejects three alternatives. "Use this skill when working with hooks." is in the wrong person and is vague. "Load when user needs hook help." is not third person. "Provides hook guidance." has no trigger phrases.

**The body.** The target length for the SKILL.md body is 1,500-2,000 words. Besides `references/patterns.md`, the skill-development skill names three other destinations for detail: `references/advanced.md` for advanced techniques, `references/migration.md` for migration guides and `references/api-reference.md` for API references.